A user who already holds a static JWT can paste it in to authenticate Claude Desktop's connection to a Denodo MCP Server. If the token should be renewed automatically, a refresh token grant can handle that, though this step is optional. The pasted-JWT approach is the OAuth bearer token mode of the Denodo MCP Connector, a Claude marketplace extension for Denodo Virtual DataPort.